**Q: My beta Bedrock API session on the Claude Platform uses an S3 resource. How do I find out if the mount failed?**

Look for `session.error` events. In a beta Bedrock API session that has an `s3_mount` or `s3_object` resource, these events report a mount or copy that failed, or a `working_directory` that cannot be created. They can report other causes too, so a `session.error` event does not always point to one of those problems. Watching for them matters in such sessions because a Create Session request with `initial_events`, or a Send Events request, does not wait for the session's sandbox and still goes through if the sandbox does not start.